**Passing a version string or beta values when setting a spend limit**

A request that writes a spend limit through the Claude API may carry a version string such as `2026-10-21`, and it may carry an array of AnthropicBeta values. Neither is marked as required for the beta Set Spend Limit method (`POST /v1/organizations/spend_limits`). The version string travels in the header named `anthropic-version`, and the array travels in the header named `anthropic-beta`.